**Q: My coworker's Data retention screen in the Claude Console looks different from mine while we set up our AWS key. Is one of us missing something?**

Compare the dropdown menu at the top of the page first, because it controls what you see during customer-managed encryption key (CMEK) setup on Claude Platform.

If the **Encryption keys** section, where keys are added and verified, isn't showing, select **Organization** in that dropdown. To attach a key, select a specific workspace in the same dropdown, pick the key under **Encryption key**, and click **Save**.

Check the workspace name before you confirm. Attaching is irreversible: the key can't later be removed from that workspace or replaced.